Thinking cannot be switched off or given a token budget on Claude Opus 5.5, Claude Opus 5.6 or Claude Sonnet 5.6. A Claude API request that tries, by sending `disabled` or by sending `budget_tokens` in the `thinking` parameter, fails with status 400. Code carried over from older models, where `thinking: {type: "enabled", budget_tokens: N}` is the form to use, needs that value replaced. The single setting these models accept is adaptive thinking, `thinking: {type: "adaptive"}`.